An early end of Claude Code's built-in safety check is something Anthropic can apply to an organization's Code sessions in Claude Desktop if its LLM gateway forwards requests to the Claude API. The check, which can review Auto mode actions in place of the model provider, otherwise ends for all organizations on February 16, 2027. After an early end, Code asks the user to approve actions that need a review, or refuses them, in cases such as these: **Server-side Auto mode checks** is off, no result came back, or the request for the review was refused.